**Decision guide: where data belongs in an MCP app**

An MCP app server sends data to an interactive widget displayed in chat, and the host caps how much text a tool result may contain. The following questions draw on the payload-budgeting reference of the `build-mcp-app` skill, in the mcp-server-dev plugin of anthropics/claude-plugins-official.

**Does the widget need this data while Claude does not?** Geometry, image bytes and similar blobs fall into this group, and they stay out of the tool result. A separate tool serves them, and the widget requests them once it has mounted:

```js
const topo = await app.callServerTool({ name: "get-topojson", arguments: { level } });
```

**Should Claude see that helper tool?** It should not. Marking it with `_meta.ui.visibility: ["app"]` keeps it out of Claude's tool list.

**Can the result grow with the query?** Tabular data grows with row count times column count. An app that handles one query correctly and then fails when asked for "all of X" has probably crossed the host's cap for that reason, and the server should enforce its own cap on the payload.

**Do rows have to be cut?** Truncating rows is the last resort, taken only after columns have been pruned to those the rendering spec references. When it happens, the payload includes `{ truncated: N }` so that the widget can label the data as truncated.